The `/chronology` skill, part of the litigation-legal plugin in Anthropic's claude-for-legal GitHub repository, tells Claude to load the same base context in both of its modes, `--matter` and `--documents`. That context is the plugin configuration file CLAUDE.md, any earlier `chronology.md` for the matter, and whatever files or paths the user supplies during the session. Within CLAUDE.md, `## Outputs` gives the work-product header and `## Decision posture` gives the privilege-flagging rule. In-house users' document sources come from `## Landscape`, while a firm associate's platform and custodians come from `## Case theory` and `## Document review`.